**I assumed `third_party_interactive_content_enabled` was the log entry for artifacts using connectors. Did I map that wrong?**

Yes, those belong to different settings. In Claude's compliance activities feed, `third_party_interactive_content_enabled` records a change to the organization setting that lets Claude display maps, images and other visual content from third-party services. The entry you want is `artifact_connectors_enabled`, which records a change to the organization setting that lets artifacts use connectors.

Both are `type` values in the `updates` array of a `ClaudeOrganizationSettingsUpdated` activity, returned by the Compliance API endpoint `GET /v1/compliance/activities`. An entry for the connectors setting has this shape, with both value fields optional and nullable:

```json
{
  "type": "artifact_connectors_enabled",
  "current_value": false,
  "previous_value": true
}
```